**Q: I figured the widgets in the email-agent demo (anthropics/claude-agent-sdk-demos) just hold their data in React memory. Do I have to add my own storage if I want it kept?**

You don't. The demo's UI State and Components System already has persistent storage: the backend's `DatabaseManager` keeps UI state in SQLite. The data lives on the backend, and the React component only receives it through its `state` prop. Above `DatabaseManager` sits `UIStateManager`, which handles the database operations for UI state. From an action or a listener you save a new value through the context:

```typescript
await context.uiState.set(stateId, state);
```

The matching `context.uiState.get` call reads the state back by its `stateId`.